The `debug` command (`commands/debug.md`) belongs to the claude-for-msft-365-install plugin in Anthropic's anthropics/financial-services GitHub repository. It has Claude help an enterprise admin work out why a deployed Claude for Office add-in isn't working. Claude first asks the admin to describe the symptom, then routes by the answer. The six routes cover users still seeing old config after a manifest update, a "Connection failed" message, an add-in missing from Excel or PowerPoint, testing a manifest locally by sideloading it, a sign-in popup that fails or loops (handled under admin consent), and needing the browser devtools console.